`ANTHROPIC_API_KEY`, `ANTHROPIC_AUTH_TOKEN` and `ANTHROPIC_BASE_URL` are the environment variables that the Anthropic C# SDK reads when an `AnthropicClient` for the Claude API is created with no settings in code:

```csharp
using Anthropic;

AnthropicClient client = new();
```

Each variable fills one client property. `ANTHROPIC_API_KEY` supplies `ApiKey`, `ANTHROPIC_AUTH_TOKEN` supplies `AuthToken`, and `ANTHROPIC_BASE_URL` supplies `BaseUrl`.